**`external_storage_id` in `anthropic_beta_workspace`**

`external_storage_id` is a read-only String holding the External Storage ID, which starts with `estrg_`. In the Anthropic Terraform provider's `anthropic_beta_workspace` data source it appears under `inference_data_privacy` in both `safeguards_storage.external` and `transcripts_storage.external`. One exception applies through Claude Platform on AWS: storage whose `provider_config.type` is `aws` has its bucket ARN as its ID instead, `arn:<partition>:s3:::<bucket_name>`, where `<partition>` is the partition of the bucket's region.

```hcl
data "anthropic_beta_workspace" "example" {
  workspace_id = var.workspace_id
  betas        = ["efs-2026-10-01"]
}

output "storage_id" {
  value = data.anthropic_beta_workspace.example.inference_data_privacy.safeguards_storage.external.external_storage_id
}
```